**Am I right that the ADITUS Evo connector is pitched as more than a lookup tool, and that it claims to automate workflows too?**

That is correct. The Claude marketplace listing for ADITUS Evo names three things users can do through simple conversational interactions: explore data, automate workflows and make informed decisions. The same listing describes the connector as transforming "complex event data into actionable insights" and says it is "Designed for speed, precision, and scalability." These statements are the listing's own description of the product. ADITUS Evo is an MCP (Model Context Protocol) connector that links AI assistants with the ADITUS Evo event platform, and its listing presents the overall aim as making data-driven decisions about events easier.